Which workspace does a new Claude Managed Agents session belong to? The response that creates the session answers this in its headers, so the workspace ID can be saved right then. No separate technique is needed: the SDK's raw-response header accessors that work for Messages API calls work on other Claude API endpoints too, including the Managed Agents APIs. In Anthropic's Python SDK, given a raw `response`, the header to request is `anthropic-workspace-id`:

```python
workspace_id = response.headers.get("anthropic-workspace-id")
```